Local scope is where a Model Context Protocol (MCP) server ends up by default when you convert another client's setup instructions into a Claude Code command. The default is the same for all three starting points: `claude mcp add` with a URL, `claude mcp add` with a launch command, and `claude mcp add-json` with the object inside an `mcpServers` block. To have the server written to project or user scope instead, add `--scope project` or `--scope user` to the command.